Idle timeouts on streaming connections need raising if they are short and you stream structured outputs or strict tool use from Claude Sonnet 5.6. The output comes in larger pieces, and the gap between events can reach 30 seconds. Streaming code also needs a completeness check: a tool call that never got its `content_block_stop` event is unfinished, so don't run it and don't send it back. Such a stream can close with an `error` event.